# Code review: issuer validation in an MCP client's OAuth callback

This language-neutral pseudocode checks `iss`, the RFC 9207 parameter naming the authorization server behind a response. The review applies Model Context Protocol (MCP) proposal SEP-2468 (2026-03-25, Final).

```text
if iss is present and not authorization_response_iss_parameter_supported:
    discard the response
if lowercase(iss) != lowercase(expected issuer):
    log a warning
continue the flow
```

**Comment 1: a mismatch must end the flow.** The client MUST determine the issuer it expects for the request, compare the received `iss`, and reject on any difference. After failed validation it MUST treat the response as invalid and abort. A logged warning does neither.

**Comment 2: remove the lowercasing.** The match has to be exact. Servers are obliged to send precisely the identifier advertised through metadata discovery, an `https` URL without query or fragment (RFC 8414 Section 2), so nothing needs normalizing.

**Comment 3: compare instead of discarding.** The first branch follows the SHOULD in RFC 9207 §2.4, which that RFC leaves to local policy. SEP-2468 specifies comparison even when the server does not advertise support. The expected issuer comes from metadata already validated per RFC 8414 §3.3, so it is an authentic baseline and security is not relaxed. Servers often emit `iss` before their metadata is updated, and discarding would break legitimate flows for no gain.

```text
if iss is present:
    if iss != expected issuer: reject and abort
else if authorization_response_iss_parameter_supported:
    reject and abort
continue the flow
```

The `else` branch mirrors the Go and TypeScript SDK reference implementations, which reject a missing `iss` only when support is advertised. SEP-2468 is a historical record; the current MCP specification governs.